Warp's method for judging whether a whole self-improving agent system is getting better uses numbers that people already watch. The Warp team recommends tracking global metrics, namely time to merge, contributor count and cost, and feeding them back into the improver agents, which are the observers that propose edits to other agents' skill files. For deployment, the team advises going crawl-walk-run.